**Was the reasoning cut off, or is the summary just blank?**

A blank thinking block can turn up where a summary was expected, and the block alone does not say why. The response's stop reason is the thing to check: it tells whether the reasoning was ended by a refusal or by the output limit. If it shows neither, the blank block can still be legitimate. On Claude Opus 5.6 and Claude Sonnet 5.6, the Claude API setting `"display": "summarized"` in the `thinking` parameter can yield an empty block in a response that finished normally.